Priya is building an internal dashboard for her platform team. Each row stores the ID of one MCP tunnel, and she wants a click on a row to show that tunnel's current name and domain without her copying values into a spreadsheet by hand.

The Get Tunnel endpoint of the Claude API does this. `GET /v1/tunnels/{tunnel_id}` fetches a single MCP tunnel by its ID. It belongs to the Tunnels API, which is in research preview, may change without a deprecation period, and requires the `anthropic-beta: mcp-tunnels-2026-06-22` header. Her backend makes this call for the clicked row:

```bash
curl https://api.anthropic.com/v1/tunnels/$TUNNEL_ID \
    -H 'anthropic-version: 2026-10-21' \
    -H 'anthropic-beta: mcp-tunnels-2026-06-22' \
    -H "Authorization: Bearer $ANTHROPIC_API_KEY"
```

The response describes that one tunnel and includes `display_name` and `domain`, which are the two values her dashboard shows.